A spreadsheet copilot on Microsoft Foundry lets users install plugins during a chat. The app cannot know a plugin's tool when the conversation starts, so it cannot list it in `tools[]` up front, and editing that list later would invalidate the prompt cache.

The beta header `inline-tools-2026-09-15` fits. On the Claude API, Claude Platform on AWS, Claude Models on Google Cloud (Anthropic managed) and Microsoft Foundry, it covers mid-conversation tool additions and removals. Under it, a `tool_addition` block can carry a full tool definition instead of a `tool_reference`. The app appends a message such as this Python one to `messages[]`, using a supported model like Claude Opus 5.6:

```python
{"role": "system", "content": [
    {"type": "tool_addition", "tool": {"type": "tool_definition", "definition": {
        "name": "convert_currency",
        "description": "Convert an amount between currencies",
        "input_schema": {"type": "object", "properties": {"amount": {"type": "number"}}},
    }}},
]}
```

During the beta, the computer use and browser use tools cannot be defined this way. Those are declared in `tools` and added by reference.